**Can a host app widen what Claude Code is allowed to do?**

A host application that starts Claude Code can add permission allow rules and sandbox allowlists through parent settings, the settings an app supplies at launch. It cannot override an administrator's deny or ask rules, which are evaluated before every allow rule and so remain in force regardless. Claude Code does screen parent settings against an allowlist of restrictive keys, yet a few permitted keys grant access instead of limiting it. To stop the host's allow rules and sandbox allowlists from applying, administrators set the `allowManaged*Only` locks in managed settings.